With the key created and Anthropic's service principal in place, the developer of a wedding-planning assistant on Claude has one Azure job left: letting Anthropic use the key. She prefers clicking through the Azure portal and has the vault's permissions screen open.

That is the wrong screen. For customer-managed encryption keys (CMEK) with Azure Key Vault, the role is assigned on the key itself, not on the vault:

1. Open the key vault, select **Keys**, and open the key.
2. Select the key's **Access control (IAM)** tab and click **Add > Add role assignment**.
3. On the **Role** tab, select **Key Vault Crypto Service Encryption User** and click **Next**.
4. On the **Members** tab, click **Select members**, search for `anthropic-cmek-client-us`, and select it. Click **Select**, then **Next**.
5. On the **Review + assign** tab, click **Review + assign**.

The role lets Anthropic's application read the key's metadata and wrap and unwrap other keys with it.